`retrieve`, `update` and `delete` on `client.beta().sessions().resources()` each act on one resource of a Managed Agents session in the Anthropic Rust SDK's beta API. All three address `/v1/sessions/{session_id}/resources/{resource_id}`, using GET, POST and DELETE respectively, and each has its own return type. The `list` method drops the resource ID, calls `GET /v1/sessions/{session_id}/resources`, and returns `Page<BetaManagedAgentsSessionResource>` when awaited.

```rust
// ResourceRetrieveParams -> BetaManagedAgentsGetSessionResource
client.beta().sessions().resources().retrieve(retrieve_params).await
// ResourceUpdateParams -> BetaManagedAgentsUpdateSessionResource
client.beta().sessions().resources().update(update_params).await
// ResourceDeleteParams -> BetaManagedAgentsDeleteSessionResource
client.beta().sessions().resources().delete(delete_params).await
// ResourceListParams -> Page<BetaManagedAgentsSessionResource>
client.beta().sessions().resources().list(list_params).await
```